**Get Skill Version and Delete Skill Version**

Get Skill Version and Delete Skill Version are the endpoints of the Claude platform's Skills API that target one version of one skill. Their shared path, `/v1/skills/{skill_id}/versions/{version}`, has two placeholders: `{skill_id}` for the skill and `{version}` for the version. Get Skill Version is called with **GET**, and Delete Skill Version is called with **DELETE**.

```
GET    /v1/skills/{skill_id}/versions/{version}    Get Skill Version
DELETE /v1/skills/{skill_id}/versions/{version}    Delete Skill Version
```